# Decision guide: what to do with web search in Claude

Use this table to match a situation to the right action. It describes web search, Claude's ability to consult the internet during a chat in the Claude apps, on supported models such as Sonnet 5.5, Opus 5 and Haiku 5.5. It assumes that the feature is on. You enable it with "Web search" under the "+" button, except in the new Claude experience, which has no toggle. Team and Enterprise workspaces also need an Owner or Primary Owner to enable it in Organization settings > Capabilities.

| Your situation | What to do | What to know |
|---|---|---|
| The answer changes over time. | Ask the question directly. | A question about recent information, like "Are there any upcoming meteor showers?", prompts Claude to search for current data. |
| You are following a fast-moving field. | Ask for the latest news. | "What are the latest developments in quantum computing?" is the kind of wording that leads to a search. |
| The task needs nothing current. | Say so in your message. | You can write an instruction into the prompt telling Claude to leave web search unused. Where the toggle exists, you can also switch it off. |
| You want results for your area. | Request localized results. | Claude may use your location for the response, as inferred from your IP address. |
| You want content removed. | Go to the Claude Help Center. | Removal requests belong on the page titled "Report, block, and remove content from Claude" (https://support.claude.com/en/articles/10684638). |